A small team building a log-analysis tool browses the Claude models on Amazon Bedrock and spots two it hasn't tried: `anthropic.claude-mythos-5-2` and `anthropic.claude-mythos-5-1`. A developer adds them to the tool's model dropdown, figuring that any AWS account using Claude can call them.

Being listed doesn't make them open to everyone. Claude Mythos 5.2 and Claude Mythos 5.1 have limited availability on Bedrock. They can be used only by organizations verified through Anthropic's verification programs, of which the Cyber Verification Program is one example:

```text
https://support.claude.com/en/articles/14604842
```

If the team's organization hasn't been verified, those two entries should come out of the dropdown in favor of models without that limit, such as Claude Opus 5.5. A verified organization calls them on `bedrock-runtime` by inference profile ID, a routing prefix plus the base ID, for example `global.anthropic.claude-mythos-5-2` or `us.anthropic.claude-mythos-5-1`.